After you give a self-hosted Claude Managed Agents server on PostgreSQL a new credential encryption key, it can still decrypt with the previous one if you keep that key available during the rotation. Put the new key in `CMA_STORE__CREDENTIALS_ENCRYPTION_KEY`, which has to be set for this to work. The earlier keys go in `CMA_STORE__CREDENTIALS_ENCRYPTION_KEYS_RETIRING`. Use the environment for them: startup fails if `store.credentials_encryption_keys_retiring` appears in the YAML settings file.